When a Claude Opus 5.6 stream ends with an `error` event, it may leave a partial tool call behind. An application that streams strict tool use or structured outputs should not execute that call, and should keep it out of what it sends back in later requests. The way to identify an unfinished call is to check whether it received a `content_block_stop` event.